`axt-verify`, Anthropic's verifier for the beta Access Transparency transparency log, has one or more of Anthropic's published log signing keys built into every release. These keys sign the log's checkpoints, which are short statements that commit to every entry so far. Since the trusted keys ship inside the binary, `axt-verify` never asks the API which key to trust. A key rotation by Anthropic therefore calls for an upgrade: on the switch date, you move to the release that carries the new key.